**`action_urls()` in the Anthropic Rust SDK**

`client.user_profiles().action_urls()` is an accessor nested under user profiles in the Anthropic Rust SDK, and `create` is its only method. That method takes `ActionUrlCreateParams`, calls `POST /v1/user_profiles/{user_profile_id}/action_urls`, and returns a `UserProfileActionUrl` when awaited. The path ties the request to one profile through its `user_profile_id`.

```rust
// params: ActionUrlCreateParams
client.user_profiles().action_urls().create(params).await // UserProfileActionUrl
```